Aroha looks after a bulk ticket-tagging job at a software company. Her failure report shows a single line, "some requests failed", and the on-call staff want to know what sort of failure each one was.

The Claude API's Message Batch results make that distinction. When a line of the results file has a `result` with `type: "errored"`, the object at `result.error.error` is a `BetaErrorObject`, and it is one of nine kinds:

- `BetaInvalidRequestErrorObject`
- `BetaAuthenticationErrorObject`
- `BetaBillingErrorObject`
- `BetaPermissionErrorObject`
- `BetaNotFoundErrorObject`
- `BetaRateLimitErrorObject`
- `BetaGatewayTimeoutErrorObject`
- `BetaAPIErrorObject`
- `BetaOverloadedErrorObject`

Aroha can build her report with nine categories to match. She records each failed request's `custom_id`, the developer-provided ID on the same line, together with the nested error object, so the staff can see which ticket failed and how.